**Logging out of Claude for M365 during a 401**

Logging out of the Claude for M365 add-in deletes saved Outlook conversations, and it doesn't fix a 401 error while the connection details and the sign-in stay the same. On a third-party platform connection, do the checks first, even if the error says to sign out: confirm the gateway token with IT, or on a direct-cloud connection verify the Entra ID group, the enterprise application assignment where one is required, and the OIDC trust or OAuth client configuration.